The meaning of `created_at` depends on who or what changed the attestation. In the Activity Feed of Anthropic's Compliance API, an `org_security_control_attestation_updated` activity records a change to a Security posture attestation. For a change made by a person, `created_at` is the time of that change. For an automatic change, such as an `action` of `lapsed` (the attestation ended automatically), it is the time at which the change was recorded, and that can be later than the change behind it.